**Workspace creation never finishes with Enterprise Frontier Safeguards selected**

*I filled in the form, clicked through, and the Claude Console didn't complete it. Who handles this?*

Your Anthropic account team does. Before you write to them, confirm the inputs. On the [Workspaces](https://platform.claude.com/settings/workspaces) page you select **Enterprise Frontier Safeguards** (a beta feature), then your storage, and your own key if you use one. A bucket under **Sealed Safety Data storage** is mandatory, because the Console can't create such a workspace without it.

If the bucket isn't selectable, check that it passed **Test setup**. Two situations go to the account team: a bucket that passed the test and still can't be selected, and a creation that the Console doesn't finish.